Beekeepers upload hive inspection notes to a small Go app that still calls a Claude model released before the 4.6 generation. Its developer wants Claude to reason over several weeks of notes before suggesting a next step, and plans to allow 500 tokens for that.

On models older than Opus 4.6 and Sonnet 4.6, the Anthropic Go SDK enables thinking, Claude's internal reasoning, with a fixed token budget: `anthropic.ThinkingConfigParamOfEnabled(N)`. Two limits bound `N`. The minimum is 1024, which rules out 500, and the budget must be less than `MaxTokens`.

```go
MaxTokens: 16000,
Thinking:  anthropic.ThinkingConfigParamOfEnabled(2048),
```

Here 2048 meets both limits. This form belongs to older models. It is deprecated on Opus 4.6 and Sonnet 4.6, and it returns a 400 on Opus 4.7+, Sonnet 5+, and Fable and Mythos 5/5.1/5.2, which use adaptive thinking.